Demo mode in the Prior Authorization Review Skill of anthropics/healthcare activates only when two conditions both hold: the provider's NPI is a recognized demo NPI, and the member ID matches the skill's sample data. Its sole effect is to skip the NPPES lookup, the normal check of that NPI, setting `provider_verified = True` and using placeholder provider details. All MCP servers must still be connected, and the ICD-10 and CMS Coverage calls still run. A demo NPI without a matching member ID is treated as real and looked up normally, which prevents accidental activation in production.